While tidying an inherited upload script, a university IT specialist finds a header line that mentions a beta. He wants to know whether he can delete it without breaking the script that updates the faculty's Claude Plugin.

He can, on one condition. On Claude Plugins API requests such as Create Plugin Version (`POST /v1/organizations/plugins/{plugin_id}/versions`), the header `anthropic-beta: ce-plugins-2026-09-01` is accepted but not required. A request that leaves it out must send the `anthropic-version` header. Keeping the line is therefore fine, and removing it works only if the script sends `anthropic-version`:

```bash
curl https://api.anthropic.com/v1/organizations/plugins/$PLUGIN_ID/versions \
    -H 'Content-Type: multipart/form-data' \
    -H 'anthropic-version: 2026-10-21' \
    -H "Authorization: Bearer $ANTHROPIC_API_KEY" \
    -F 'files[]=@/path/to/file'
```

The Plugins API is open to Claude Enterprise organizations only, and this endpoint takes an Admin API key with the `write:plugins` scope.